An engineer at a logistics firm runs an agent that gains new tools as a conversation with Claude goes on. After the agent adds a tool from a second MCP server, the next request fails, and he notices that a tool from the first server goes by the same name.

The Claude Messages API reports this as HTTP 400 with the error code `tool_name_conflict`. It means that a tool made available in `messages`, the list of conversation messages in the request, takes a name that is already held. The existing holder is an available tool of another kind, or an available tool of another MCP server.

To find the cause, he compares the name of the newly added tool with the names of the tools already available. The error's `details` is a `ToolNameConflictErrorDetails` object whose `error_code` is `"tool_name_conflict"`.